**Q: I've written Go for years but never touched the Claude API. What does a first request look like in the official client?**

In the Anthropic Go SDK, `client.Messages.New` takes a context and an `anthropic.MessageNewParams` value, and returns a message along with an error:

```go
package main

import (
	"context"
	"fmt"
	"log"

	"github.com/anthropics/anthropic-sdk-go/v2"
)

func main() {
	client := anthropic.NewClient()

	message, err := client.Messages.New(context.Background(), anthropic.MessageNewParams{
		Model:     anthropic.ModelClaudeOpus5_6,
		MaxTokens: 1000,
		Messages: []anthropic.MessageParam{
			anthropic.NewUserMessage(anthropic.NewTextBlock("Suggest a name for a bakery.")),
		},
	})
	if err != nil {
		log.Fatal(err)
	}

	for _, block := range message.Content {
		if textBlock, ok := block.AsAny().(anthropic.TextBlock); ok {
			fmt.Println(textBlock.Text)
		}
	}
}
```

The prompt is built in two layers: `NewTextBlock` wraps the string, and `NewUserMessage` wraps that block. `anthropic.ModelClaudeOpus5_6` selects `claude-opus-5-6`. Check `err` before reading the response.